**Q: Does the model have to decide between polling, streaming and webhooks, or keep calling `events/poll` itself?**

No, that work belongs to the client SDK. In the MCP Events extension (SEP-3415, created 2026-10-05, for protocol revision `2026-07-28` and later), the client SDK chooses the delivery mode and runs the loop. The model sees only the events that arrive.

The three modes are poll (`events/poll`), push (a long-lived `events/stream` request) and webhook (a callback URL registered with `events/subscribe`). The SDK can pick only among the modes that an event type lists in its `delivery` field, which may be any non-empty subset of the three. Whichever one it uses, the mechanics of delivery stay out of the model's view.